At midday a customer support lead rewrites the guidance that Claude follows in her Slack channel, adding a new rule about how to word refund summaries. A piece of work that Claude began that morning is still going, and she wonders whether it now follows the new rule.

It does not. In Claude Tag, the guidance lives in the `instructions` of a Bundle, a set of grants and instructions attached to Slack channels or workspaces. The beta organization API changes them through Update Bundle:

```
POST /v1/organizations/claude_tag/bundles/{bundle_id}

{"instructions": "Start each refund summary with the order date."}
```

Only sessions that start after the change use the new instructions. Sessions already running keep the instructions they started with, so the morning's session stays on the old wording. To see the refund rule in effect, she needs to look at a session that began after her update.